Amara's agent checks product listings one by one on an older Claude model. She wrote a helper that deletes the oldest messages whenever the history looks long, and it keeps discarding things the agent needs.

SDK-based context compaction in the Anthropic Python SDK (0.74.1 or later) fits her case, since it summarizes the history and continues from the summary. She passes this parameter to `tool_runner`:

```python
compaction_control={
    "enabled": True,
    "context_token_threshold": 5000,
}
```

`context_token_threshold` is the token count at which compaction triggers. The value 5,000 comes from a demonstration, so she should test others.

The Claude Cookbook of November 24, 2025 positions this SDK approach for older models, or for summarizing with a different, cheaper model. If Amara moves to Opus 4.6, the recommendation changes to server-side compaction, which manages context automatically without SDK-level configuration.